**A ticket parked until mid-December**

A developer at a landscaping company notices that too few Cowork sessions appear to use the calendar connector. Knowing that several connector counts change on December 14, 2026, she marks the bug "recheck after the 14th."

The wait will not settle it. Her number is `distinct_session_connector_used_count` from connector usage in the Claude Enterprise Analytics API, and its gap has no cutoff date. On any date, the field can leave out many Cowork cloud sessions, which are sessions that run in Anthropic-managed environments instead of on the user's machine. The limitation holds in `cowork_metrics` and equally in `chat_cowork_unified_metrics.sessions`, the object for Chat and Cowork unified, so switching objects does not recover the missing sessions.

Since her company runs Cowork in the cloud, she closes the ticket as a known limitation and labels the figure as a possible undercount.